**Is the Field monitor digest organized site by site?**

I pictured one heading for arXiv, another for Hacker News, and so on.

**Answer:** No. The instructions in the Field monitor template for Claude Managed Agents tell the agent to cluster posts by theme rather than by source. Each cluster is named for its claim or shift, such as "inference-time scaling beats more params for reasoning" instead of "5 papers about o-series models".

Every cluster gets a one-paragraph synthesis, the 2-3 strongest sources, and a "so what" line. That line says whether the finding changes how a builder should work today or is lab-only. Apart from the clusters, the digest lists the people whose posts drove the most discussion in the window, judged by HN points, citations and RT velocity.